Keeping one prompt cache hit across all turns, while still giving the model access to more tools over time, is possible in the Claude API. Load only a few tools up front and cache them. Any additional tool is found on demand and appended to the conversation history rather than to the prefix. The two pieces that make this work are tool search, for discovery, and `defer_loading`, for holding tools back.